**Code as ground truth in the re:Invent 2025 agent demo's documentation**

When the written description of Anthropic's riv2025-long-horizon-coding-agent-demo disagreed with reality, developers were told to treat the code as ground truth and to update the document. The description reflects one point in time, having been generated from the `main` branch's codebase as of `2026-02-25`, and the repository is archived and no longer maintained. Both the rule and the date appear at the end of ONBOARDING.md, the Developer Onboarding Guide.